**Troubleshooting: "I switched off Help Improve Claude. Is my data out of every model now?"**

*Applies to:* Claude consumer accounts (Free, Pro, Max and similar), including Claude Code used from those accounts.

*Situation:* You turned off the "Help Improve Claude" toggle, which controls model training, and expected all of your past activity to disappear from Anthropic's models.

*What actually changes:* The setting affects future training. From the moment it is off, new chats and new coding sessions are not used for future model training. Chats and coding sessions that were stored earlier are also dropped from future model training runs. Because the setting spans both chat and coding, a Claude Code session run from your Free, Pro or Max account falls under the same rule as a conversation in the app.

*What does not change:* Your data stays in any model training that had already started before you flipped the toggle, and it stays in models that were already trained. Turning the setting off does not reverse either of those.

*The safety exception:* Conversations flagged by Anthropic's safety classifiers are handled differently. Even with the setting off, a flagged conversation may be used to improve Anthropic's internal trust and safety models, to detect harmful content, to enforce Anthropic's policies, or to advance its safety research. So the promise about new chats and sessions holds for ordinary use, with flagged conversations as the stated carve-out.